An application following one subagent in a multiagent Claude Managed Agents (beta) session can choose between paginated history and a stream. That subagent's events live in its session thread. For history, `GET /v1/sessions/{session_id}/threads/{thread_id}/events` pages through past events; this is ListThreadEvents, or `client.beta.sessions.threads.events.list` in Python and TypeScript. For a server-sent events (SSE) connection, `GET /v1/sessions/{session_id}/threads/{thread_id}/stream` is the route; it is called StreamThreadEvents and maps to `client.beta.sessions.threads.events.stream`.